The empty filter entry `tags[claude_project][team][]=` asks the Usage and Cost Analytics API for usage that has no value for the project tag `team`. With the SDK or the `ant` CLI, an empty string as the value does the same thing. Keys that the organization hasn't created behave predictably: an empty entry on such a key matches all usage, while an actual value on it matches nothing. Project tag filtering is in beta, with the header `analytics-usage-cost-2026-08-24`.